**Q: I'm new to MCP. If there's one official registry of servers, does that mean other directories are supposed to go away?**

The plan points the other way. The MCP Registry Working Group's charter names, as one of its success criteria, an active ecosystem of sub-registries consuming the official MCP Registry API. A sub-registry further distributes metadata about Model Context Protocol (MCP) servers, and the criterion has sub-registries drawing on the official registry's API. The working group lists this sub-registry ecosystem among the things it owns, alongside the registry service, the `server.json` schema and the registry API specification. One caution if you plan to build your own: the official registry's codebase supports that one instance only and is not intended for external deployments.